The Claude Academy course "Claude with Google Cloud's Vertex AI" is divided into eight topic modules. In order, they are Accessing Claude with the API, Prompt evaluation, Prompt engineering techniques, Tool use with Claude, Retrieval Augmented Generation, Features of Claude, Model Context Protocol, and Agents and workflows. A final assessment follows the last of these modules.